A serious violation of community standards, which includes inappropriate behavior that is sustained, cuts a person off from all interaction and public communication with the community for a specified time. While the ban lasts, the person may not interact publicly or privately with the people involved, nor make unsolicited contact with those enforcing the Code of Conduct, and breaking these terms may result in a permanent ban. The GitHub repository anthropics/claude-tag-plugins places this third in its Code of Conduct's four levels, under the name Temporary Ban.